The 120,000-token context length of `voyage-context-4` and `voyage-context-3` comes with a condition. These Voyage AI contextualized chunk embedding models otherwise cap the combined size of all inputs at 32,000 tokens, a limit on the total and not on each input. Reaching the larger limit requires one setting: `enable_auto_chunking` must be `true`.